Coding has sped up at a logistics company, and its enterprise architect wants to see what the finished picture looks like when every part of software delivery uses AI. The AI-native SDLC playbook on Claude.com draws that picture. A follow-up article dated December 17, 2026 called it the most popular article on the site.

The playbook is a blueprint for an enterprise software development lifecycle (SDLC) in which six stages are each fully enabled by AI: plan, design, build, test, deploy and maintain. Its goal is that acceleration at one stage isn't bottlenecked by another. It was written from Anthropic's own experience and from its work with large, regulated enterprises, and governance and auditability were essential components of each step. The architect can use the six stages to compare the company's present process with that end state.